So that ideas stop waiting for someone to write them up, a team can record an idea a single time, phrased the way its originator would phrase it, in a version-controlled markdown file that the next lifecycle stage can act on right away. That file covers the what, the why and the constraints, and works as a proto-spec. Louis Claxton's AI-native SDLC playbook, published by Anthropic on August 21, 2026, names the file `intent.md` and places the practice in its first stage, Plan, under the title "Capture as intent.md."